Two components fall under the BSD 2-Clause License heading in the third-party notices of the GitHub repository anthropics/skills. One carries a copyright for 2014-2022 held by the imageio developers, and it is imageio at version 2.37.0. The other carries a copyright for 2019-2025 held by imageio, and it is imageio-ffmpeg at version 0.6.0.